A developer migrating a Zoom Phone integration may want three things at once: to confine OAuth token use to server code, to work with the current call history/call element model, and to keep accepting old payload fields until the move is finished. Those are the three stated goals of a phone skill example in the Zoom plugin for Claude, found under `partner-built` in Anthropic's knowledge-work-plugins GitHub repository. Its title is "Phone API Service Pattern (Migration-Safe)".